# Reference: stopping a custom Claude widget's access

Custom widgets in Claude for iOS (beta; Pro, Max, and Ultra plans) have a different off switch for each kind of access. A connected app is also called a connector.

| Access to end | What to do |
|---|---|
| Claude | Open the widget in Artifacts, tap "···," then "Permissions," and turn off the switch. |
| A connected app | Turn off its switch in the same place, then tap "Pause widget and delete data." |
| Websites | Delete the widget. |
| Location | Delete the widget. Turning off location for Claude in iOS Settings stops new readings. |

On the web, the permissions for a connected app or Claude are in the menu on the widget's title, under "Details," then "Permissions."

**After you turn off a permission.** On the device you used, the widget stops at once. Your other devices follow the next time the widget tries to use the app or Claude, or when you open the Claude app. The widget then reads "Update in Claude." If the access was to a connected app, the widget's saved data is lost as well.

**If you disconnect the app instead.** Disconnecting an app or turning off its connector affects any widget that uses it: that widget loses its saved data. For a widget that gets the app's content from a scheduled task, the data is lost if Claude also listed that app in the widget. Disconnecting leaves the task running, and the task's last content comes back once you connect again and open the Claude app. To stop new content from a scheduled task, delete the task.